"People who are bad at resumes are not bad at the job," according to the fair-screening reference of Anthropic's hiring-screener skill in the small-business plugin. When an application is silent on a must-have or heavily weighted criterion, a short clarifying email is usually enough to reach a decision, so the candidate is kept out of the rejection pile. The reference sees here the place where a small firm can out-hire a company that uses an applicant tracking system. Its name for this group is the "cannot assess" band.